**Integrated or external terminal: how the Claude Code CLI reaches VS Code**

How the Claude Code CLI links to the VS Code extension depends on where you launch it. Inside VS Code, press `` Ctrl+` `` for the integrated terminal and run `claude`; as long as the extension is installed, the connection happens by itself. A terminal outside VS Code takes extra steps: run `claude` from the same folder VS Code has open, then enter `/ide` and choose VS Code. Both routes need the standalone CLI installed.